**The Canva connector for Claude: an overview**

Claude's marketplace on claude.com carries a listing for a connector called Canva. A connector, in this sense, is an integration added to Claude that gives it a set of named tools for working with an outside service. The Canva connector's one-line summary names four actions that a user can perform on Canva designs from Claude: search, create, autofill and export.

The longer description in the listing uses a slightly different set of verbs. It says that users can "browse, summarize, autofill, and even generate new Canva designs directly from Claude." The listing also makes a claim about the purpose of the integration. In its words, Canva becomes "a native part of your AI workflow" and acts as "an AI-powered design agent that helps you create polished visuals faster, with less friction." That characterization is the listing's own.

Seventeen tools come with the connector. Going by their names, they fall into six areas: finding and reading designs, importing, exporting, organizing folders, commenting, and generating designs.

Generation, the capability that the listing singles out with the word "even", is served by two of the seventeen tools. The first is `generate-design`, which generates new Canva designs. The second is `get-design-generation-job`, which is listed directly after it. These two are the last entries in the tool list. The remaining fifteen tools are named for searching, reading, importing, exporting, filing and commenting on designs.